A retail chain plans to generate one plugin per store, 1,400 in all, and put them in a single collection. The developer intends to track remaining room by counting what the list call returns.

In a Claude Enterprise organization, that collection is a plugin marketplace, and one marketplace holds at most 1,000 plugins. The cap counts plugins that the Plugins API does not list, so a tally from `GET /v1/organizations/plugins` can understate how full a marketplace is. The limit is one of the upload requirements, and an upload refused for breaking it returns `400` with no `error_code` and stores nothing.

Anthropic can raise this limit. Until that happens, 1,400 plugins will not fit in one marketplace, so the chain has to settle the limit first or reduce the count, for example with one plugin per region.